**`OTEL_LOG_RAW_API_BODIES` in the Claude Agent SDK**

`OTEL_LOG_RAW_API_BODIES` is an opt-in environment variable that exports the full Anthropic Messages API request and response JSON from a Claude Agent SDK agent. The data appears as `claude_code.api_request_body` and `claude_code.api_response_body` OpenTelemetry log events. A value of `1` puts bodies inline, truncated at 60 KB by default. A value of `file:<dir>` writes untruncated bodies to disk and places a `body_ref` path in the event. Bodies can include the entire conversation history, so leave it unset unless the observability pipeline is approved to store that data.